Denying a tool call in Claude Managed Agents is supposed to keep it from running, yet an outdated TypeScript dependency can break that expectation: older versions of the session tool runner can execute a denied call. A team that lets `client.beta.sessions.events.toolRunner` run its custom tools should check which SDK version the project has installed and move to the latest `@anthropic-ai/sdk`.